**Annotated listing: the submission half of a sentiment batch in Python**

Claude's Message Batches API (`POST /v1/messages/batches`) processes Messages API requests asynchronously at 50% of standard prices. The listing below submits app reviews for labeling with Claude Haiku 5.5 through the Anthropic Python SDK.

```python
import anthropic                                                                    # A
import time
from anthropic.types.message_create_params import MessageCreateParamsNonStreaming
from anthropic.types.messages.batch_create_params import Request

client = anthropic.Anthropic()

reviews = ["Sync finally works.", "Crashes on launch.", "Does the job."]

requests = [
    Request(                                                                        # B
        custom_id=f"classify-{i}",
        params=MessageCreateParamsNonStreaming(
            model="claude-haiku-5-5",
            max_tokens=1024,                                                        # C
            output_config={"effort": "low"},
            messages=[{
                "role": "user",
                "content": f"Classify as positive/negative/neutral (one word): {text}"
            }]
        )
    )
    for i, text in enumerate(reviews)
]

batch = client.messages.batches.create(requests=requests)                           # D
print(f"Created batch: {batch.id}")
```

**A.** Four imports serve a complete batch script. The two types come from different modules: `MessageCreateParamsNonStreaming` from `anthropic.types.message_create_params`, and `Request` from `anthropic.types.messages.batch_create_params`. The `time` module is not used in this half, but the waiting loop that comes later needs it.

**B.** Three reviews produce three `Request` objects. Each holds one user message, made of the classification instruction followed by the review, and each sets effort to `"low"` in `output_config`.

**C.** A limit of 1024 tokens looks generous for one word of output. Claude Haiku 5.5 thinks by default, however, and its thinking is counted toward `max_tokens`. The number therefore has to leave room for the thinking and for the label.

**D.** The `create()` call hands back a batch object rather than the answers. Keep its `id`, because `client.messages.batches.retrieve()`, `results()` and `cancel()` all take that value as their argument.